# `AgentDefinition.disallowedTools` (Python Agent SDK)

`disallowedTools` is an optional `AgentDefinition` field in the Python Agent SDK that lists tool names to remove from a subagent's tool set. It also accepts patterns at the level of an MCP server. `mcp__server` or `mcp__server__*` removes every tool from that server, where `server` stands for the server's name, and `mcp__*` removes every MCP tool from any server. The field name is camelCase.

```python
from claude_agent_sdk import AgentDefinition

reviewer = AgentDefinition(
    description="Reviews code changes",
    prompt="You are a code reviewer.",
    disallowedTools=["Glob", "mcp__*"],
)
```